Priya, a front-end developer at a tutoring company, built a page where two people can join a live call. Both connected fine, yet when the tutor switched on a camera, nothing appeared on the student's screen. She had drawn the video tiles once, at page load, and expected them to fill in.

The `build-zoom-video-sdk-app` skill, part of the partner-built Zoom plugin in anthropics/knowledge-work-plugins, explains the cause: the Zoom Video SDK is event-driven. An app has to listen for the SDK's events and render video in response to each one. Priya needed listeners registered with `client.on(...)`, where `client` is the object from `ZoomVideo.createClient()`. The skill names three required events: `peer-video-state-change`, for another participant's video turning on or off, plus `user-added` and `user-removed`, for people joining and leaving.